**Worked example: making a Claude Academy course count at work**

Priya took two Claude Academy courses while signed in with her personal Claude account. She is also a member of her company's Team organization under the same email address, and when she opens Your learning, both courses carry the label "Personal".

The label appears when a course was taken on a personal account by someone who also belongs to a Team or Enterprise organization. Such courses don't count toward the organization, and no organization can see them. An employer sees Academy data only when the learner enrolled in a course or imported Skilljar history while signed in with the company's Claude organization, or later moved a course into it.

Priya wants credit for one of the two courses. Signed in with her organization, she proceeds as follows:

1. On Your learning she finds a banner that shows how many of her courses count elsewhere and offers to move them.
2. The confirmation lists each course, and she selects only the one she wants.
3. She confirms. Until that point nothing has moved.

After the move, her organization's owners and admins, along with members whose role includes the Analytics permission, can see that course. They also see her email address or Claude account ID, her status, and the dates she enrolled, finished, and earned a badge. Her quiz scores, number of attempts, and time spent are never shown to them. The course she left as Personal stays invisible to the company.

Had her two accounts used different email addresses, the move would not have been possible.